Marta maintains the shared Claude Code configuration for a platform team, and she keeps miscounting zeros in long timeout and token values. She has started adding a note beside each number that spells it out in words.

Claude Code's numeric environment variables remove the need for those notes. Timeouts, token budgets and retry counts accept two extra spellings. Scientific notation works, so Claude Code reads `2e3` as 2000. Digit separators also work, so `64_000` is read as 64000. Marta can group the digits with underscores and see the size of a value at a glance.

The rule has an exception. Some variables are documented as taking plain digits only, and those need the number written out, such as `64000`. Before changing the spelling of a value, Marta checks that the specific variable carries no such restriction.